**Receiver-compatible configuration for Zoom Rivet OAuth**

A receiver-compatible configuration is what the Zoom plugin's Rivet troubleshooting guide, in Anthropic's knowledge-work-plugins repository, recommends for apps that want both OAuth and API-only behavior. Its instruction reads: "For OAuth + API-only behavior, use receiver-compatible configuration and relax webhook verification as documented." The advice sits beside the guide's note that `disableReceiver: true` disables OAuth flow behavior, which rules out that setting as a way to get the combination.